Any program that runs as the same OS user can read the OAuth tokens created when someone signs in to a plugin server outside **Code** in Claude Desktop on third-party (3P). Sign-ins from **Code** are handled separately, by Claude Code's own credential store. For the others, a Mac tries the login keychain first. Windows and Linux, and a Mac whose keychain refuses the write, use an unencrypted file in the application-data directory under `plugin-mcp-auth/` or `connectors/*/plugin-mcp/`, named `.credentials.json`.